**Q: Zoom WebSocket client, start to finish: what are the stages?**

The WebSocket connection guide in the Zoom plugin (`partner-built/zoom-plugin` in Anthropic's knowledge-work-plugins repository) lays out five steps in order:

1. Generate an access token using Server-to-Server (S2S) OAuth.
2. Open the WebSocket connection with that token.
3. Receive events in real time.
4. Handle disconnects and reconnect.
5. Close the connection when done.

The token comes first because Zoom WebSocket connections require a valid one. Handling disconnects is its own stage in the lifecycle, and the guide pairs it with a reconnection example that uses exponential backoff.